**Adding, reading, changing and removing a Zoom Phone common area**

An integration that needs to add a common area in Zoom Phone calls `addCommonArea`, which is POST `/phone/common_areas`, and one that needs the full list calls `listCommonAreas`, a GET on the same path. Work on one existing common area goes through its ID:

```
/phone/common_areas/{commonAreaId}
```

Fetching its details is GET (`getACommonArea`), changing it is PATCH (`updateCommonArea`) and removing it is DELETE (`deleteCommonArea`). All five operations fall under the Common Areas tag of the Zoom Phone API, whose base URL is `https://api.zoom.us/v2`.